**Compacting a Python tool runner's context**

A Python agent built on the Claude API SDK v1.0 or later can still have its context compacted at a token threshold while using the tool runner. The compaction happens on Anthropic's servers, since these SDK versions lack support for the client-side `compaction_control` option, a beta setting found in the TypeScript and Ruby tool runners. To turn on server-side compaction, the developer adds an edit to the `context_management` parameter of the request, and that edit is named `compact_20260112`.